**`DetailedTask` (MCP Tasks extension)**

`DetailedTask` is a TypeScript union type in SEP-2663, the Model Context Protocol (MCP) Tasks Extension proposal created 2026-04-27. `tasks/get` responses and `notifications/tasks` notifications use it to deliver complete task state.

```ts
export type DetailedTask =
  WorkingTask | InputRequiredTask | CompletedTask | FailedTask | CancelledTask;
```

Each member extends the base `Task` shape. `InputRequiredTask` inlines `inputRequests`, `CompletedTask` inlines `result`, and `FailedTask` inlines `error`. `WorkingTask` and `CancelledTask` add no payload field. The SEP is Final and is kept as a historical record, so the current specification is authoritative.